A developer at a bicycle parts shop has written a Python function that reports where an order is. He wants his agent to use it, and wonders whether handing it to the process in his sandbox is enough.

Serving a custom tool (a tool run by your own code) from a self-hosted sandbox worker in Claude Managed Agents (beta) takes two steps. First, he adds an entry with `"type": "custom"` to the agent's `tools`. Second, he registers the implementation with the SDK worker, `EnvironmentWorker`, through its `tools` factory. The `name` in the declaration must match the tool the worker registers. A declaration containing `"name": "get_order_status"` pairs with this Python SDK tool:

```python
from anthropic import beta_async_tool

@beta_async_tool
async def get_order_status(order_id: str) -> str:
    """Look up an order in the internal fulfillment system by order ID."""
    return f"Order {order_id}: shipped"
```